A head of recruiting tells company counsel that the new résumé screening tool shouldn't affect the AI policy, since a person reviews its results. Counsel isn't sure that human review settles the matter.

The policy-monitor skill in the ai-governance-legal plugin (GitHub repository anthropics/claude-for-legal) uses this pattern as its illustrative example of a REQUIRED update, the class of gap where leaving the policy unchanged creates a material misrepresentation. In the example, the AI policy says "we do not use AI in employment decisions." An AI Impact Assessment (AIA) then approved an AI-assisted hiring screening tool with human review required.

The skill's conclusion is that the policy needs updating. Even with human review, AI is now involved in employment decisions, so "We do not use AI" is no longer accurate. For such a gap, a sweep quotes the current policy, describes the gap and drafts suggested language.